**I keep running into Safety Cases, Safety Notices, and Safety Case Responses in Enterprise Frontier Safeguards. Are these grouped somehow, and who is supposed to look at the cases?**

All three belong to one data category called Safety Correspondence. In Enterprise Frontier Safeguards (EFS), which is in beta, Safety Correspondence consists of Safety Cases, Safety Notices, and the Safety Case Responses that come from your side. Your own team reviews the Safety Cases.

Prompts and responses are never part of Safety Correspondence. They appear in the other two categories that can go into your customer-owned storage bucket: Sealed Safety Data, where they are encrypted in Anthropic's format along with model reasoning, and Transcripts, which are readable copies for your team.